**Our team builds charting agents and web-app agents on Claude Managed Agents (beta). Should both share one setup, and who scales the containers?**

Separate environments suit this well. In Managed Agents, an environment is a reusable configuration template for spinning up containers in Anthropic's infrastructure. You can create one environment for data visualization and another for web development, each with its own package set, and each session then references the environment that fits its job through `environment_id`.

Scaling is not your job in this arrangement. Anthropic handles scaling, the container lifecycle and work orchestration. Your part is defining the templates and picking the right one when you create each session.